**Q: Hex plugin for Claude: four tools, three of them thread-related. Correct?**

Correct. The Hex plugin in the Claude marketplace lists exactly four tools:

- `search_projects`
- `create_thread`
- `get_thread`
- `continue_thread`

Three of the names end in `_thread`, and the remaining one, `search_projects`, refers to projects. These tools belong to a plugin that connects Claude to a Hex workspace, and its listing describes two uses: finding Hex projects and answering questions with the Hex agent. The listing gives the four tools by name only, under the heading "Tools".